**Q: Will an older Claude model just ignore `inference_geo` if it doesn't support it?**

It won't be ignored. On a model earlier than Claude 4.6, a Messages API request that includes `inference_geo` fails with a 400 error. The parameter, which controls where model inference runs for a request, is supported only on Claude 4.6 and later models. Examples include `claude-opus-4-6`, `claude-sonnet-4-6`, `claude-opus-5-6` and `claude-haiku-5-5`.

If a shared helper function builds requests for several models, have it add `inference_geo` only when the target model is 4.6 or later and leave the parameter out otherwise. The error comes from including the parameter at all on an earlier model, so sending the default value `"global"` doesn't avoid it.